Making someone an admin of a Claude Console organization can't be scripted through an invite, since the Console is the only place where `admin` is granted. A provisioning script that invites people through the Admin API chooses instead among `user`, `developer`, `billing`, and `claude_code_user`. In Python (Anthropic SDK 1.1.0 or later), the chosen value goes into the `role` argument of `client.beta.organization.invites.create()`:

```python
client.beta.organization.invites.create(
    email="new.teammate@example.com", role="claude_code_user"
)
```